Priya copied an HTTP helper from another project that talks to the Claude API. The helper sets the API key and the version header and nothing else. She is about to reuse it to shut down an MCP tunnel, and a reviewer notes that something is missing.

The missing piece is the beta header. The Claude Tunnels API is a research preview that may change without a deprecation period, and its requests, Archive Tunnel included, require `anthropic-beta: mcp-tunnels-2026-06-22`. Priya adds that line to the call:

```bash
curl https://api.anthropic.com/v1/tunnels/$TUNNEL_ID/archive \
    -X POST \
    -H 'Content-Length: 0' \
    -H 'anthropic-version: 2026-10-21' \
    -H 'anthropic-beta: mcp-tunnels-2026-06-22' \
    -H "Authorization: Bearer $ANTHROPIC_API_KEY"
```

She checks the tunnel ID twice before running it, since archiving a tunnel is irreversible.